State corporate codes are amended regularly, which is why a rule on board consents has to be checked for currency before anyone relies on it. A confirmed rule should come with a citation to the controlling statute section and to whatever charter or bylaw provisions support it. An unconfirmed rule should be marked for an attorney to verify and not presented as settled. Claude works under these instructions in Step 4 of the `/written-consent` skill, which belongs to Anthropic's claude-for-legal corporate-legal plugin.